An invoice processing dashboard has a progress bar meant to advance as each tool argument streams in. After the team began requesting JSON-formatted answers, the bar sits empty and then jumps to full.

The dashboard streams strict tool calls on the Claude API, using `strict: true` so that Claude's inputs follow the tool's JSON Schema. Strict input can come one parameter at a time or all at once when the call ends. Two examples of the second case are requests with a JSON output format and requests that Inference hooks govern: in both, the whole call arrives at the end.

The jump matches that behavior, since the dashboard's requests now carry a JSON output format. A simple waiting indicator suits these requests better than a per-argument bar, and the stream handler should remain able to process both delivery patterns.